**`BetaCodeExecutionOutputBlock` and `BetaCodeExecutionOutputBlockParam`**

`BetaCodeExecutionOutputBlock` is an object in the Claude beta Messages API with two fields: `type`, whose value is `"code_execution_output"`, and `file_id`, which is a string. Its param counterpart, `BetaCodeExecutionOutputBlockParam`, has the same two fields with the same `type` value. The example uses a placeholder in place of a real file identifier.

```json
{
  "type": "code_execution_output",
  "file_id": "FILE_ID"
}
```